An hourly check for accounting emails, instead of a process that stays running, is possible with the Accounting Email Listener from the email-agent demo of the anthropics/claude-agent-sdk-demos repository. The Python script is best switched to single run mode with `listener.run_once()`, since that mode does one pass and exits. A scheduled entry with the pattern `0 * * * *` then changes into the email-agent directory and executes `/usr/bin/python3 accounting_email_listener.py`. The entry is added to cron by running `crontab -e`.